**Getting 403s from `claude-opus-5-6` on Google Cloud, Google managed. The model ID looks right. What's missing?**

Check whether data sharing is on. On Claude Models on Google Cloud (Google managed), requests to Claude Opus 5.6 return a 403 error until you turn on data sharing. Your ID is the correct one for that platform. The exemption is for projects approved to use Claude Opus 5.6 with zero data retention (ZDR), which don't need the data sharing step.

The status code differs from the one on the Claude API. There, a request that doesn't meet the Claude Opus 5.6 requirement for 30-day data retention returns a 400 error. On the Google managed offering, missing data sharing shows up as a 403.